Revenue accountants extracting ASC 606 fields from contracts in Claude Cowork depend on the same context each time: their accounting policy, the list of fields they capture and the patterns that describe a standard deal. To have that context stay attached to the work, take the folder used for revenue recognition intake and create a project from it.